**Keeping the built-in guard when ordering mods in Claude Code**

An administrator who lists only the company's own mod at the front of the order drops Claude Code's built-in guard, the policy mod that normally loads before anything a user installs. The reason is that a `prependPlugins` value in managed settings takes the place of the default instead of extending it. Where the guard doesn't load, none of its options apply. The guard doesn't have to be turned on through `enabledPlugins`; it only has to appear in the list, under the id `sec-default@builtin`.